**Six names from our `anthropic` Python imports fail on 1.x: `Transport`, `ProxiesTypes`, `AsyncTransport`, `ProxiesDict`, `HUMAN_PROMPT` and `AI_PROMPT`. Can you map each to its new home?**

Four of them map to `httpx2`, the maintained fork of `httpx` that the 1.x SDK uses for HTTP. The other two have nowhere to go.

| Removed in 1.x | Use instead |
|---|---|
| `anthropic.Transport` | `httpx2.BaseTransport` |
| `anthropic._types.AsyncTransport` | `httpx2.AsyncBaseTransport` |
| `anthropic.ProxiesTypes` | `httpx2.Proxy` |
| `anthropic._types.ProxiesDict` | `httpx2.Proxy` |
| `anthropic.HUMAN_PROMPT` | no replacement |
| `anthropic.AI_PROMPT` | no replacement |

For the transport and proxy types, change the imports and every reference. Find-and-replace won't fix `HUMAN_PROMPT` or `AI_PROMPT`, because 1.x removed those constants without providing a new name for either.